Enrolling an AWS account in the Amazon Bedrock program for offering your customers zero data retention (ZDR) on Claude has prerequisites that come before any enrollment command. Anthropic must have approved that AWS account, the status must show `eligible`, and ineligible traffic must already be gone from it. With those in place, this AWS CLI call enrolls the account:

```bash
aws bedrock put-trusted-access-program-account-enrollment \
  --program-identifier anthropic-zdr-platform \
  --opt-in enabled \
  --region us-east-1
```

The opt-in has taken effect when the status is `enabled`.